**If my slides pass the pitch-deck skill's visual check, they'll look right in PowerPoint too, correct?**

Not necessarily. The pitch-deck skill in Anthropic's anthropics/financial-services repository validates slides with LibreOffice, and it warns that LibreOffice does not render PowerPoint files accurately. According to the skill, LibreOffice mangles fonts, gradients, shape positions, text wrapping and some table formatting. The check is useful for structural faults: missing content, broken tables and placeholder formatting left in place. It cannot detect font substitution, subtle alignment shifts or gradient problems. A slide that looks clean during validation may still have issues once it is opened in Microsoft PowerPoint.